User management is the name for handling a Claude Enterprise organization's members and groups from code, and the work is done with the Admin API. Each member has one Claude Enterprise organization role, such as primary owner, organization owner or user. Groups connect members to custom roles, and they belong to the parent organization, the level that holds linked organizations. An Enterprise Admin API key manages the organization through the APIs that its scopes cover.